Autocomplete stopped working in a language-school app. The developer had moved the schema for student enrollment details out of the TypeScript source and into a shared file that he imports. Claude's answers still arrive fine, yet the compiler now rejects every property access on the result.

The app uses structured outputs, which hold Claude's response to a JSON schema, through the Claude TypeScript SDK's `jsonSchemaOutputFormat()` and `client.messages.parse()`. How the schema reaches the helper decides the type of `parsed_output`. An imported or generated schema yields `unknown`. A schema declared with `as const` lets TypeScript work out the type automatically:

```typescript
format: jsonSchemaOutputFormat({
  type: "object",
  properties: {
    language: { type: "string" },
    evening_classes: { type: "boolean" }
  },
  required: ["language", "evening_classes"],
  additionalProperties: false
} as const)
// parsed_output: { language: string; evening_classes: boolean } | null
```

If the schema must stay imported, the code has to narrow the `unknown` value before using it.